**Q: I assumed the 30-day retention rule was specific to Claude Fable 5 and went away with 5.1. Can Claude Fable 5.1 run under zero data retention?**

The rule carried over. Claude Fable 5.1 and Claude Mythos 5.1, both launched September 1, 2026, require 30-day data retention, as Claude Fable 5 does. Neither model is available under zero data retention unless Anthropic expressly authorizes it. Moving from Claude Fable 5 to Claude Fable 5.1 therefore leaves the retention requirement as it was, and express authorization from Anthropic is the one exception.